`phase_names` is a Python dict, keyed by (run ID, phase ID), for printing progress of Claude Managed Agents (beta) workflow runs, the executions of agent-written multi-agent programs. `workflow_run.created` fills it from `workflow_run_id` and `phases`, where each phase has an `id` and `name`, and also supplies the run's `name`. `workflow_run.phase_started` looks up `workflow_run_phase_id`, falling back to the ID itself. `workflow_run.status_ended` supplies `result.type`.

```python
phase_names: dict[tuple[str, str], str] = {}

for event in stream:
    match event.type:
        case "workflow_run.created":
            for phase in event.phases:
                phase_names[event.workflow_run_id, phase.id] = phase.name
            print(f"Run started: {event.name}")
        case "workflow_run.phase_started":
            phase_id = event.workflow_run_phase_id
            key = (event.workflow_run_id, phase_id)
            print(f"  Phase: {phase_names.get(key, phase_id)}")
        case "workflow_run.status_ended":
            print(f"Run ended: {event.result.type}")
```